**How hard should a refactoring agent think?**

An engineer runs a Claude API agent that migrates legacy services over many turns of editing and testing. To be safe, she set it to think as much as possible, and each migration is now expensive.

Her dial is effort, set through `output_config.effort` on Claude models that expose it; it scales thinking and tool-call depth. On long-horizon coding, effort is a real tradeoff. In Anthropic's published runs, each step down gave up a few points of pass rate, in single digits, for a substantially lower cost per task. The highest settings bought little for a large multiple of the cost.

She can therefore expect to lose some passes by stepping down, and the top setting may not be earning its price. The curve depends on both workload and model, so she should replay sample migrations in a scratch environment at each accepted level and compare pass rate with cost.